**Q: I figured the support bot in Anthropic's guide sends Claude only the customer's newest message each turn. Isn't that what `process_user_input` does?**

A: No, it sends the entire history. In the Python `ChatBot` class from Anthropic's customer support agent guide, the method first adds the new input to the stored conversation as a `"user"` message, then passes all of `session_state.messages` to Claude with `max_tokens=2048`:

```python
def process_user_input(self, user_input):
    self.session_state.messages.append({"role": "user", "content": user_input})

    response_message = self.generate_message(
        messages=self.session_state.messages,
        max_tokens=2048,
    )

    if "error" in response_message:
        return f"An error occurred: {response_message['error']}"
```

`generate_message` is the helper that calls the API and turns any exception into `{"error": str(e)}`. The check right after it catches that case and returns the error text as a string. Tool handling and text extraction come later in the method.